**Q: Logs show 400 `prefix_binding_mismatch` entries since yesterday. Does that mean 400 separate problems?**

Probably far fewer. On Claude API models with preserved thinking, such as Claude Fable 5.1, a `prefix_binding_mismatch` entry means that a replayed `thinking` block no longer matches the conversation before it. One edit to an earlier turn invalidates every thinking block after it, and the same stale block fails again on every later request that replays it. A single long conversation can therefore produce many entries.

In production, alert on the first `prefix_binding_mismatch` entry per conversation instead of the total count. A per-request count overstates the damage. Whether a conversation broke, and at which turn, is the measure that shows if a fix worked.